**How to go from a legal question to a draft with Legal Brain Agent**

Legal Brain Agent is an MCP server, a component that gives Claude direct access to what its Claude marketplace listing calls "Japan's top legal database." It is meant for lawyers and corporate legal professionals. The steps below follow the order of work that the listing describes.

1. **Have the contract in place.** Use of the server requires a paid LegalBrain エージェント (Legal Brain Agent) contract. Without that contract, the condition for using it is not met.

2. **Put the research question from within Claude.** The agent searches across statutes, case law, books and guidelines, among other information sources, and it is designed to carry out complex research and tasks autonomously.

3. **Read the answer together with its citations.** A citation here is a stated reference to where the content came from. According to the listing, every output includes citations and rests on highly reliable sources, and the result is a substantiated answer that is practical for real-world legal work.

4. **Draft the document in Claude.** With the agent's answers as the basis, a user can write the document directly within Claude. The examples given are legal documents, reports for executives, negotiation materials and internal regulations.

A corporate legal professional asked to brief management, for instance, could research the issue through the agent, go through the cited answer, and then draft the report for executives in Claude from that answer.